The customer support team at a software firm keeps a pinned Slack note listing the models Claude can run on. Aisha, who maintains it, suspects it has gone stale and doesn't want to test names one at a time.

Claude Tag, which lets Team and Enterprise plan members work with Claude in Slack, can report the current list itself. Aisha asks in the thread, in plain language:

```text
@Claude what models can I use here?
```

The answer reflects the models Anthropic offers, narrowed by her organization's settings, so it is the set her team can actually request. She can replace the pinned list with that one question. Once a teammate picks a model, they ask Claude to switch to it in the thread. The reply acknowledging the switch still names the previous model in its footer, and the new model appears in the footer of the next reply.